`anthropic-version` and `anthropic-beta` are the two optional headers of Update Service Account Workspace Member, the beta Claude API endpoint that changes a service account's role in a workspace. `anthropic-version` is a string, and `anthropic-beta` is an array of `AnthropicBeta` values. In a curl request, the version header can be passed like this:

```bash
-H 'anthropic-version: 2026-10-21'
```